`UserMessageParam` is the user message type for non-beta Claude API requests in the Anthropic C# SDK. It goes with the `Anthropic.Models.Messages` namespace and the `client.Messages.Create` method. A beta request replaces all three and adds a `Betas` list of beta flags.

| | Non-beta | Beta |
|---|---|---|
| Client path | `client.Messages.Create` | `client.Beta.Messages.Create` |
| Namespace | `Anthropic.Models.Messages` | `Anthropic.Models.Beta.Messages` |
| Message type | `UserMessageParam` | `BetaUserMessageParam` |
| Flags | none | `Betas = ["<beta-flag>"]` |

Both namespaces define a `MessageCreateParams`, and the right one is the one that matches the client path being called.